**How Zoom's webinar endpoints are addressed**

The partner-built Zoom plugin in the anthropics/knowledge-work-plugins GitHub repository is a Claude plugin for planning, building and debugging Zoom integrations. Its rest-api skill includes a REST API webinars reference, which covers the Zoom endpoints for creating and managing webinars programmatically. Those endpoints fall into three path families, and the identifier in each path shows what the request acts on.

The first family is creation. A new webinar is made with a `POST` to a path built around a user ID rather than a webinar ID:

```bash
POST /users/{userId}/webinars
```

The second family acts on a webinar that already exists. All three operations share the path `/webinars/{webinarId}`, so the HTTP method alone decides what happens. `GET` retrieves the webinar, `PATCH` updates it and `DELETE` deletes it.

```bash
GET /webinars/{webinarId}
PATCH /webinars/{webinarId}
DELETE /webinars/{webinarId}
```

The third family deals with registrants, the people registered for a webinar. It extends the webinar path with `/registrants`. A `GET` on that path lists the webinar's registrants, and a `POST` adds a registrant.

```bash
GET /webinars/{webinarId}/registrants
POST /webinars/{webinarId}/registrants
```

Across the six endpoints, `{userId}` appears once, in the creation call, and `{webinarId}` appears in the other five. `POST` is used twice with different results: under `/users/{userId}/webinars` it creates a webinar, and under `/webinars/{webinarId}/registrants` it adds a registrant.